**I haven't touched the `ant` CLI since November 2026. My Managed Agents have custom tools. Anything to do before running `ant apply` again?**

Update `ant` first. On December 9, 2026, custom tools in Claude Managed Agents gained permission policies, and API responses changed along with them: a custom tool with no policy began to appear with `always_allow`. Because of that new value in responses, the release notes told `ant` users to update the CLI before their next `ant apply`.

This applies even if you never set a policy, since tools without one are exactly the tools that show `always_allow`. If you do want a policy, use `auto` to have the server check each call or `always_ask` to approve each one yourself, and have your application run only the allowed calls.